Fatima administers both a Claude Enterprise organization and a Claude Console account for a game studio. Staff on the Enterprise side sign in again every 14 days, and she wants the same rhythm for developers in Console. When she opens the dropdown there, 14 days is missing.

Nothing is broken. Shortened session length, the setting that caps how long a user's session lasts, has its own list of durations in a Console account: 1 day, 3 days, or 7 days. The 14-day and 28-day choices belong to Enterprise organizations, whose list is 1, 7, 14, or 28 days.

In Console, the longest value is 7 days. Logged in as an Admin, Fatima goes to the Security page, locates Policies, clicks "Enable" next to Shortened session length, selects her duration, and confirms with "Enable."